**Q: Do I have to log Claude into Slack again for each new conversation? And does one login cover all my apps?**

The answer to both is no. Claude reaches a tool like Slack through a connector, a link between Claude and a system where your work is kept. You authorize a connector once, and Claude can then use that tool in any conversation. One connector doesn't cover every app, though: when customizing Claude Cowork, you add a connector for each tool you want Claude to use. Someone working across Slack, Salesforce and Jira would add three connectors and authorize each of them a single time.